Wispr Flow's integration for Claude provides three calendar tools and two tools for scratchpad notes, as shown on its Claude marketplace listing. The calendar tools are:

```
get_calendar_event
search_calendar_events
resolve_calendar_link
```

The scratchpad note tools are:

```
get_scratchpad_note
search_scratchpad_notes
```

Together these five account for part of the integration's 16 tools.